**Q: How is a notebook's score calculated in the cookbook-audit skill?**

The cookbook-audit skill in the anthropics/claude-cookbooks repository gives a notebook an overall score out of 20. That total is made up of four dimensions, each scored out of 5:

1. Narrative Quality
2. Code Quality
3. Technical Accuracy
4. Actionability & Understanding

In the audit report, the overall result appears as X/20 in the Executive Summary, and each dimension appears as X/5 under Detailed Scoring with a brief justification and specific examples. The skill's workflow tells the auditor to apply the scoring guidelines objectively when scoring each dimension.